**Q: My CLAUDE.md scored 55 in a claude-md-improver audit. That's an F, isn't it?**

A 55 is a C. The claude-md-improver skill, from the CLAUDE.md Management plugin in anthropics/claude-plugins-official, grades CLAUDE.md files (Claude Code's project context files) on a 100-point scale with five bands:

| Grade | Score | Meaning |
|---|---|---|
| A | 90-100 | Comprehensive, current, actionable |
| B | 70-89 | Good coverage, minor gaps |
| C | 50-69 | Basic info, missing key sections |
| D | 30-49 | Sparse or outdated |
| F | 0-29 | Missing or severely outdated |

At 55, the skill's description of your file is that it has basic information but lacks key sections. An F requires a score of 29 or lower, and a B begins at 70.